Some evals in a skill benchmark may vary widely between runs while others stay stable, as in the sample note that begins "Eval 3 shows high variance (50% ± 40%)". Certain eval types may also prove consistently harder or easier, and a result may surprise by contradicting what was expected. Checking for these three things is the job of the cross-eval step, the third step in the benchmark process of the analyzer agent in Anthropic's skill-creator plugin.